**Q: I'm writing hooks that answer permission requests in Claude Code, and I run most work as background sessions. If my hook prints a malformed response, can I tell from the session list, or do I only see that it's waiting on permission?**

You can tell from the list, starting with Claude Code v2.1.248. That release covered the case where a background session waits on a permission decision after a `PermissionRequest` or `PreToolUse` hook printed an invalid answer. The session's row in agent view then names the hook event and the schema error.

Before v2.1.248, the row showed only the pending request. Agent view is the research-preview screen opened with `claude agents` that lists all your background sessions.